**Moving a project to a new value fails, clearing it works**

Take a project tagged `quarter` with the value `Q1`. Through the beta project tag endpoints of the Claude Admin API, code finds it can strip that tag off the project, yet it can't switch the project to `Q2` and can't add `Q2` to the key's list of values. That pattern of allowed removal with blocked new values and blocked list additions is what applies when the tag key itself has been archived.